**Putting a name on an Office agents session outside Claude.ai sign-in**

Spans from Office agents running on Amazon Bedrock, Google Vertex AI, or a gateway show what happened in a session, but the add-in holds no Claude.ai identity to attach to them. In these direct provider deployments, the user is determined by matching the session found in your custom OpenTelemetry collector with records that you keep elsewhere. Those records are your identity provider's logs: the request log of your bootstrap endpoint, access logs from the gateway, or Entra sign-in events.